**Q: Can I leave an `.npmrc` that points to our own registry in a plugin for the Claude plugin directory?**

Not if the plugin uses a package launcher or runs a package install. In that case, leave out any package-manager configuration file that sets a registry, index, proxy, or other package source. `.npmrc`, `bunfig.toml`, and `uv.toml` are examples.

The result depends on what the plugin does:

- **It uses a launcher**, which is a command that downloads a package and runs it, such as `npx`, `bunx`, `uvx`, or `uv run`: validation in the developer portal blocks the plugin.
- **It runs a package install**: the plugin is held for a reviewer with the finding **Install may use a custom registry or package source**.

Remove the file before you select **Validate**.